**Q: I keep mixing up tools and hooks in the Claude Agent SDK. If I want to log activity or block a risky action, which do I use?**

Use a hook. In the Agent SDK's Python API, a hook is a callback that the SDK fires automatically on lifecycle events, such as a user submitting a prompt or a tool being about to run. The model never sees it, and hooks are meant for guardrails, context injection, logging and blocking.

A tool works the other way around. It appears in the model's tool list, and the model chooses to call it mid-turn. Tools are for capabilities the agent needs. The deciding question is who triggers it: the model triggers tools, and the SDK triggers hooks.